Decisions about AI models at one personal injury legal AI startup are steered by an internal system for AI cost and forecasting. That system was itself built with Claude. The startup is EvenUp, and the builders were the team of its Principal Machine Learning Engineer, Emre Yamangil, as described in the case study Anthropic published about EvenUp as a Claude customer.